**Who sends which header? cURL, the `ant` CLI and the SDKs compared for EFS storage requests**

Customer-owned storage in Enterprise Frontier Safeguards (EFS, in beta) keeps a workspace's Sealed Safety Data in your own bucket. Setting it up for Amazon S3 through the Admin API involves two kinds of request. External Storage requests act on Anthropic's record of your bucket, which is distinct from the bucket itself. Workspace requests that set `inference_data_privacy` attach or detach the storage.

| Item | cURL | `ant` CLI and Anthropic SDKs |
|---|---|---|
| Credential (`org:admin` access token) | You send it in `authorization: Bearer` | Sent for you |
| `anthropic-version` | You send `2026-10-21` | Sent for you |
| `anthropic-beta: efs-2026-10-01` on External Storage requests | You send it | Sent for you |
| The same beta on workspace requests that set `inference_data_privacy` | You send it | You pass it yourself |

With cURL the rule is uniform, since each request carries the same three headers:

```
anthropic-version: 2026-10-21
anthropic-beta: efs-2026-10-01
authorization: Bearer $ANTHROPIC_AUTH_TOKEN
```

The CLI and the SDKs (Python, TypeScript, C#, Go, Java and PHP among them) take over most of that work but leave two tasks to you. One is the last row of the table: on attach and detach requests, give `efs-2026-10-01` to the SDK, or add `--beta efs-2026-10-01` in the CLI. The other is the environment. Put the token in `ANTHROPIC_AUTH_TOKEN` and unset `ANTHROPIC_API_KEY`, because the API key is the credential that gets sent when both variables have values.